Oren works in central IT for a holding company whose subsidiaries each have their own linked Claude Enterprise organization. He wants to see one subsidiary's Claude add-ons without asking its administrator for a key.

The List Plugins endpoint of the Claude API, `GET /v1/organizations/plugins`, allows this through the `organization_id` query parameter. Oren needs a `read:org_audit` or `read:compliance_org_data` key created for all of the parent organization's linked organizations; the second scope works only while the Compliance API is enabled. With such a key, `organization_id` names a child organization to read instead of the organization the key was created in, given as its UUID or its `org_`-prefixed ID.

Any other key may pass only its own organization's ID, and another organization returns a 404. A key with no organization of its own must always pass `organization_id`. Claude Platform (Claude Console) and HIPAA-readiness organizations lack the Plugins API.